A machine can have Bash on its `PATH` and still fall short as a worker host for self-hosted Claude Managed Agents (beta). The reason is how shell commands get started: the worker's `bash` tool skips any `PATH` lookup and executes one hard-coded location. Before you deploy a worker, confirm two things about the machine. Its operating system has to be Linux or macOS, and Bash has to be present at exactly `/bin/bash`.